**Q: I'm sure `/tui fullscreen` used to work in my restricted Claude Code sessions, and now it refuses. Is that a regression?**

No, and the old behavior had a catch you may not have noticed. A renderer switch restarts the Claude Code process, and some session restrictions can't be passed to the new process. Before v2.1.234, Claude Code went ahead with the restart regardless, and the relaunched session ran without those restrictions.

From v2.1.234 on, Claude Code declines the restart, shows `Cannot switch renderers in this session`, and leaves everything unchanged. To get the renderer you want, run `/tui fullscreen` or `/tui default` in a session started without the restrictions, where the `tui` setting gets saved.